# CLI and Console compared: working with a Managed Agents memory store

Anthropic's "Agents that remember" workshop, given at Code with Claude 2026, shows two routes for attaching a memory store to a Claude Managed Agents session and for inspecting the store afterward. A memory store is persistent, filesystem-like storage that an agent reads and writes across sessions. One route uses the preview `ant` CLI, and the other uses the Console at platform.claude.com.

| Task | `ant` CLI | Console |
|---|---|---|
| Attach a store | Add `--resource '{"type":"memory_store",...}'` to `ant beta:sessions create` | Add a memory resource while creating the session |
| See what was written | `ant beta:memory-stores:memories list --memory-store-id "$MEM"` | Browse the store's file tree under Memory Stores |
| See the edit history | `ant beta:memory-stores:memory-versions list --memory-store-id "$MEM"` | Browse the store's edit timeline under Memory Stores |

**Attaching.** On the command line, the `--resource` flag causes the store to be mounted into the session's container. The Console asks for three settings on the memory resource: Memory store, Access and Instructions. The workshop selects its store `cwc-memory`, sets Access to Read & write, and enters the Instructions "Track which CwC sessions I have attended, resource links I mention, and anything I flag to follow up on."

**Inspecting.** The two `list` commands take the store's ID, held in `$MEM`. Together they return the files or entries that the agent wrote and their full edit history, which reveals what the agent chose to remember and how it arranged that material. A Console user opens Memory Stores and selects `cwc-memory` to view the file tree and the edit timeline.